Hannah, a cycling coach, got tired of the daily briefing tile on her phone. She took it off the Home Screen and later deleted the Claude app, assuming the briefings had ended.

They may still be running. Her tile was a custom widget from Claude for iOS (in beta on Pro, Max, and Ultra), and its content came from a scheduled task. That task may keep running after the widget is removed from the Home Screen, after a sign-out, or after the app is deleted, and each run counts toward usage limits.

Three actions stop it: asking Claude to stop it, deleting the task under Scheduled, or deleting the widget itself. The last one has an exception. Deleting the widget doesn't stop a task in a project or a task that Hannah made herself.